# Code Review: A Python Verifier for Inference Hooks

This excerpt comes from an AI security server for Inference hooks, the Claude Enterprise feature in which Anthropic sends signed requests and waits for an allow or deny verdict. The variables `message_id`, `timestamp` and `signatures` hold the `webhook-id`, `webhook-timestamp` and `webhook-signature` headers, and `body` holds the received bytes.

```python
key = base64.urlsafe_b64decode(secret.removeprefix("whsec_"))
payload = f"{message_id}.{timestamp}.".encode() + json.dumps(json.loads(body)).encode()
expected = "v1," + base64.b64encode(hmac.new(key, payload, hashlib.sha256).digest()).decode()
ok = expected == signatures
```

**Line 1.** Use a standard base64 decoder. The secret after `whsec_` is encoded with the alphabet containing `+` and `/`, as is the header signature. URL-safe decoders derive the wrong key bytes when the secret contains either character, which most secrets do.

**Line 2.** The body gets parsed and re-serialized before hashing. The HMAC has to cover the raw bytes exactly as they arrived.

**Line 4.** The header may hold several space-separated `v1,<base64>` values, and one match is sufficient. The comparison must also be constant-time. Pass bytes to `hmac.compare_digest`, since it raises on non-ASCII `str` input.

The corrected version uses only the standard library:

```python
key = base64.b64decode(secret.removeprefix("whsec_"), validate=True)
payload = f"{message_id}.{timestamp}.".encode() + body
expected = b"v1," + base64.b64encode(hmac.new(key, payload, hashlib.sha256).digest())
ok = any(
    hmac.compare_digest(expected, candidate.encode())
    for candidate in signatures.split()
)
```

**Still needed around it.** Return False when a header is missing, when the timestamp can't be parsed or is over 300 seconds from the server clock, when decoding the secret raises `ValueError`, and when the key is empty. A published Standard Webhooks verification library is an alternative to maintaining this code.